Minutes instead of weeks is the time frame claimed for three jobs: pressure-testing messaging, validating a shift in positioning, and getting a read on a launch. The claim appears in the Claude marketplace listing for a connector aimed at product, marketing and research teams that need user insight as fast as their work moves. That connector is august Digital Twins, which works with models of users trained on a company's own data.